# Walkthrough: the life of a worktree that Claude Code creates for an agent

A subagent is a helper that splits off work inside a Claude Code session. This one, stored in `.claude/agents/`, asks for its own worktree, a separate working directory with its own branch:

```markdown
---
name: refactorer
description: Applies mechanical refactors across many files
isolation: worktree
---

Apply the requested refactor across every affected file, then run the tests
and report the results.
```

**Creation.** Under default settings, Claude Code puts the worktree in `.claude/worktrees/`, bases it on the repository's default branch, and checks out tracked files alone.

**Local configuration.** The tests read gitignored files, so the project root holds a `.worktreeinclude` with a pattern on each line:

```text
.env
.env.local
config/secrets.json
```

Both env files and the secrets config arrive in the subagent's worktree. The same list serves `--worktree` sessions and parallel sessions in the desktop app, since it applies to any worktree Claude Code creates with git. A project that uses a `WorktreeCreate` hook copies these files in the hook script instead.

**Protection.** Claude Code runs `git worktree lock` on the agent's worktree, which keeps concurrent cleanup away during the agent's first run, before any resume.

**The background-session case.** A worktree that Claude Code created for a backgrounded session carries the same lock for as long as that session runs. The periodic cleanup sweep leaves it in place, and `git worktree remove` refuses it. Should the session be killed, the sweep releases the lock, because Claude Code set it and the process has exited. A lock that you add with `git worktree lock` is different: the sweep never releases it.